**I'm attaching workspaces to a federation rule in TypeScript. Since `add` takes the rule ID first, `remove` does too, right?**

No, `remove` breaks that pattern. In the Anthropic TypeScript SDK, `client.organization.federation.rules.workspaces` manages the workspaces of a federation rule. Its `list` and `add` methods start with the rule ID, but `remove` starts with the workspace ID:

```ts
// GET /v1/organizations/federation_rules/{federation_rule_id}/workspaces
client.organization.federation.rules.workspaces.list(federationRuleID, { ...params });

// POST /v1/organizations/federation_rules/{federation_rule_id}/workspaces
client.organization.federation.rules.workspaces.add(federationRuleID, { ...params });

// DELETE /v1/organizations/federation_rules/{federation_rule_id}/workspaces/{workspace_id}
client.organization.federation.rules.workspaces.remove(workspaceID, { ...params });
```

The return types differ as well. Listing gives a `FederationRuleWorkspacesPageCursor`, adding gives a `FederationRuleWorkspace`, and removing gives a `WorkspaceRemoveResponse`. All three accept a params object as their second argument.